**Q: Half my students use Windows. What do I tell them so the Claude CLI sign-in works with their scripts?**

Give them two instructions. First, they can install the `ant` CLI inside Windows Subsystem for Linux (WSL), using the curl install script, and sign in there:

```bash
curl -fsSL https://platform.claude.com/install/ant.sh | sh
ant auth login
```

Second, anyone who signs in inside WSL should also run their scripts inside WSL. The CLI stores an access token when you sign in, and running the code in WSL is what lets it find that sign-in when it calls the Claude API.